Revoke nothing on a Claude Enterprise MCP tunnel if the signature check after setup fails to print `OK`. That check confirms that the stored server certificate was signed by the stored certificate authority (CA), and `OK` is the condition for continuing to replace a setup-created CA. It uses `openssl verify` on both Helm and Docker Compose; the Compose form, run in the deployment directory, is:

```bash
sudo openssl verify -no-CApath -no-CAstore -CAfile data/ca.crt data/tls.crt
```